The Air Quality Index (AQI) widget is one of eight interactive widgets in the Tomorrow.io Weather MCP App, a plugin in the Claude marketplace. It shows current air quality alongside weather inside a Claude conversation. The app's listing describes this pairing as "ideal for deciding whether to head outside." Comparing AQI across several places is handled by a separate widget, Multi-Location Air Quality.